# Briefing: Zoom's Classic Peering Scopes

**Subject.** The Zoom plugin for Claude, found at partner-built/zoom-plugin in the anthropics/knowledge-work-plugins repository, carries a classic OAuth scopes reference that matches each Zoom scope to the APIs associated with it. Under Phone, it lists three peering scopes, all of which govern E164 numbers sent via the peering API.

**The three scopes.** `phone_peering:read:admin` is described as viewing those numbers. `phone_peering:write:admin` is described as viewing and managing them. `phone_peering:master` is described as viewing and managing the numbers that belong to subaccounts.

**Viewing numbers.** Four APIs sit under `phone_peering:read:admin`: List ported numbers, Get ported numbers details, List peering phone numbers and List carrier peering phone numbers.

**Changing numbers.** The entry for `phone_peering:write:admin` has three APIs: Add peering phone numbers, Update peering phone numbers and Remove peering phone numbers. Although its description includes the word "view", the reference places no list API under it.

**Working with subaccounts.** Five APIs are associated with `phone_peering:master`. It can list, add, remove and update peering phone numbers, and it can list carrier peering phone numbers. This makes it the only one of the three whose entry combines list APIs with APIs that change numbers.

**A point to check.** Among the peering scopes, the two ported-number APIs appear only under `phone_peering:read:admin`. The master scope's entry includes neither List ported numbers nor Get ported numbers details.